**Question:** Is there a minimum OpenTelemetry version for tracing with the Anthropic Java SDK? Our requests to the Claude API aren't carrying trace context, and I suspect the dependency tree.

**Answer:** Your suspicion fits a known cause. When some other dependency in the build holds `opentelemetry-api` at a version older than 1.57.0, the Java SDK can show either of two symptoms: its spans never reach the tracer provider you registered, or its requests go to the API without trace context (headers such as `traceparent` that link the API's spans to yours). Check which version your build actually resolves, and upgrade `opentelemetry-api` to 1.57.0 or newer.